**`desktopHome` set to `off` and Claude's virtual machine**

`desktopHome` set to `off` in a bootstrap response leaves Claude's virtual machine unused. A bootstrap response is the per-user JSON configuration that an organization's bootstrap server returns to Claude Desktop.

```json
{ "desktopHome": "off" }
```

In Claude Desktop 19.28495.1 or later, the device saves a mark when a response leaves the virtual machine unused in this way. At the next launch, the app neither downloads nor starts the virtual machine until it applies a response from the server. The mark is part of the record that signing out deletes.